**The adverse event collection window in subsection 8.3.4**

Subsection 8.3.4 of protocols drafted with the clinical-trial-protocol skill, in Anthropic's healthcare plugin, sets when adverse events are collected. Collection begins either at informed consent or at the first dose, and the protocol must specify which. Events after consent but before the first dose are captured as baseline conditions in the medical history. For drugs, collection ends 30 days after the last dose. It may run longer for devices (90 days, 6 months or through the final visit) and for long-acting agents or biologics. Serious adverse events related to the intervention are still collected beyond the 30-day period.